# Decision guide: should Claude Desktop prompt for bootstrap settings?

When a bootstrap server (an organization's HTTPS endpoint that returns each user's Claude Desktop configuration) delivers sensitive values such as a credential helper, the app either trusts them or asks the user first. The default depends on how `bootstrapUrl` reached the device.

| How `bootstrapUrl` arrived | Default |
| - | - |
| `HKLM` policy on Windows | Trusted, no prompt |
| Configuration profile on macOS | Trusted, no prompt |
| `/etc/claude-desktop` on Linux | Trusted, no prompt |
| Local configuration file | Consent dialog |
| User-scope registry policy | Consent dialog |

The first three rows are machine-scoped device management, where an admin has already made a device-level decision.

**If the default suits you,** set nothing more.

**If you want the opposite,** use `trustBootstrapDelivery`. It works both ways: it can remove the prompt where one would appear, or add one where values would be trusted. The app takes this key from device management or the local configuration file only. A bootstrap response can never supply it.

**If your configuration is a local file,** put `trustBootstrapDelivery` in that file beside `bootstrapUrl`. Do not push the key alone through device management. That single key turns the whole installation into a managed one, and the app then disregards the local file completely, `bootstrapUrl` included.

**If you build configurations in the app,** Claude Desktop 20.10192.0 or later presents the key in the in-app configuration window as a menu called **Trust bootstrap-delivered settings**. Its three choices are **Not set**, **Trust**, and **Ask each user**.